The Contact Center Android 5-Minute Preflight Runbook, part of the Zoom plugin for Claude in Anthropic's knowledge-work-plugins repository, works through seven checks in a fixed order. It first confirms the integration surface, then the required credentials, then the lifecycle order. Next it confirms event and state handling, followed by cleanup and upgrade posture. After these five confirmations it runs quick probes, and it then applies a fast decision tree that maps failure symptoms to likely causes.